Claude Fable 5.2, Claude Fable 5.1, Claude Fable 5, Claude Opus 5.6, Claude Opus 5.5, Claude Opus 5, Claude Sonnet 5.6, Claude Sonnet 5.5 and Claude Haiku 5.5 are listed for classifier refusals in both APIs that support the feature on the Claude API. A classifier refusal is what a caller receives when a safety classifier declines a request. For these nine models, the status is Available in the Messages API and Beta in Managed Agents.